The library is a feature of redesigned Claude projects, which Anthropic launched in beta in Claude Code on September 17, 2026. It sits alongside the project's memory and collects two kinds of material: the files the user adds and the artifacts Claude produces. Anthropic says that this makes it easier to find relevant materials and easier for new work to build on past efforts.